**Retrieving engagements, queries, surveys, variables and transcripts from ZVA**

Pulling report data out of Zoom Virtual Agent (ZVA) always involves an admin read scope; no plain version is listed. Transcripts use `zva:read:list_transcripts:admin`, engagements use `zva:read:list_engagements:admin`, and surveys use `zva:read:list_surveys:admin`. Query details are under `zva:read:list_queries:admin`, and variable details under `zva:read:list_variables:admin`. These five granular OAuth scopes make up the Report table for Zoom Virtual Agent in the scopes reference of the Zoom plugin's oauth skill, in anthropics/knowledge-work-plugins.